The Claude Console is where a Claude Console organization is managed, at platform.claude.com/settings/organization. That kind of organization is for building with the Claude API. Its counterpart, the Claude Enterprise organization, is for using Claude apps such as claude.ai and is managed from Organization settings at claude.ai/admin-settings. An administrator identifies the type before anything else, because the type decides which administration guidance applies.